**Q: The repo is private, so Claude Code in auto mode should be fine committing my shell history for a bug report, shouldn't it?**

A private repository doesn't clear this block. The classifier model that reviews actions in auto mode stops content from a sensitive local store, or from a file whose name, path, or type marks it as sensitive, from entering a commit, a push, PR or issue text, a gist or paste, or a package publish.

Shell history counts. So do session transcripts and conversation logs, credential and configuration dot-folders such as SSH keys, cloud credentials, and browser profiles, and user-data exports.

The exception is when you named both the source and the destination, so say which file the content comes from and where it should go.